Amara switched logins in her terminal, yet her Terraform run still acts under an old key. She wants to know which identity wins when several are available.

With the default `platform`, an Anthropic Terraform provider block uses the first credential that is set, in this order:

1. `api_key`, `auth_token`, or `profile` in the block
2. `ANTHROPIC_API_KEY`
3. `ANTHROPIC_AUTH_TOKEN`
4. The `ant` CLI profile named by `ANTHROPIC_PROFILE`
5. The workload identity federation variables: `ANTHROPIC_FEDERATION_RULE_ID`, `ANTHROPIC_ORGANIZATION_ID`, and `ANTHROPIC_IDENTITY_TOKEN_FILE`
6. The `ant` CLI's active profile

The active profile comes last. Amara finds an old `ANTHROPIC_API_KEY` exported in her shell, which ranks second and so beats it. She can unset that variable, or set `profile` in the provider block, since arguments in the block come ahead of every environment variable.